**Q: I'm a bit nervous about going live in the Claude directory. Once my listing is published, am I stuck with it as is? What if I need to change something or take it down?**

You aren't locked in. After a listing is published, you can still update your MCP server or your plugin, and you can delist it.

For a plugin bundle, a newer version that doesn't pass leaves the published version unaffected. For an MCP connector, a submitted edit to the listing can go into review, and the live listing stays until the edit is approved. A plugin with the **Delisted** status isn't visible in the directory, and you can select **Relist plugin** in the developer portal at claude.ai/directory/manage to ask for it back.